**I remember Claude writing a certain function name into a file an hour ago, but it never mentioned it in chat. Can I search the session for it?**

Yes, try transcript search. Claude Code 2.1.327, released on November 17, 2026, improved transcript search so that it finds text in edits and in written files. A function name, string or comment that appeared only in a change Claude made, or in a file Claude wrote, can therefore be found by searching the transcript. If a search misses text that you know was part of an edit, run `claude --version` to see whether your installation is older than 2.1.327.